**`actor_ids[]` and `activity_types[]` in the Claude for Government Compliance API**

`actor_ids[]` and `activity_types[]` are filters for the Claude for Government Compliance API. `actor_ids[]` returns only events performed by the listed actors, and `activity_types[]` returns only events of the listed types. Repeat a parameter to pass more than one value. The brackets are part of the name: `actor_ids` or `activity_types` sent without `[]` is ignored by the API.

```http
GET https://<claude-for-government-host>/gateway-api/v1/compliance/activities?activity_types[]=user.signed_in&activity_types[]=user.role_changed
x-api-key: <your-compliance-api-key>
```